**Q: We're weighing a migration to Claude. Has any real company used Anthropic's prompt improver for that, and what did they say?**

Kapa.ai did, and Anthropic featured it in the October 14, 2024 announcement of the prompt improver, the Anthropic Console tool that has Claude refine existing prompts. Kapa.ai is a technology company that turns a technical knowledge base into a production-ready AI assistant. It used the prompt improver to migrate multiple critical AI workflows to Claude. Finn Bauer, Co-Founder at Kapa.ai, said: "Anthropic's prompt improver streamlined our migration to Claude 3.5 Sonnet and enabled us to get to production faster."